An operations manager at an engineering consultancy keeps two spreadsheets: one listing services a new hire must approve in their AI tools, another listing places to cut off access when someone leaves. Both keep growing as the firm adds Model Context Protocol (MCP) servers.

The spreadsheets are symptoms of MCP's standard model, in which each user authorizes an MCP client for each server independently. In an enterprise, that model causes four problems. Employees must understand the authorization details of every MCP server the organization uses. Security teams can't enforce consistent access policies. Onboarding means manually authorizing dozens of services. Offboarding means revoking access at every service individually.

MCP's Enterprise-Managed Authorization extension addresses these problems by making the company's identity provider (IdP), the system behind corporate logins, the authoritative decision-maker on which MCP servers employees can access.